**Which events do the keys in `ant beta:sessions connect` actually send?**

*Experienced with the Managed Agents events API, trying to map the terminal view onto it.*

Two keys in the `ant` CLI's terminal view correspond directly to session events. Enter submits whatever you typed as a `user.message` event. Esc sends `user.interrupt`, which interrupts the running agent.

Since Enter submits, a line break needs a different key: Alt+Enter or Ctrl+J inserts a newline, which lets you compose a multi-paragraph instruction before sending. A typical correction goes like this: the agent heads down the wrong path, you press Esc, type new directions using Ctrl+J between lines, and press Enter. None of this works on a `terminated` or archived session, where the connection is read-only.